`max_characters` is an optional parameter that arrived with `text_editor_20250728`, the updated text editor tool Anthropic released for the Claude Platform on July 28, 2025. The parameter controls the truncation length, meaning where content is cut off, when large files are viewed. Besides adding it, `text_editor_20250728` fixed some issues found in the previous versions of the text editor tool.